**`SDKLocalCommandOutputMessage` (Claude Agent SDK, TypeScript)**

`SDKLocalCommandOutputMessage` is a type declared in the TypeScript Agent SDK with `type: "system"`, `subtype: "local_command_output"`, and a `content` string, but Claude Code doesn't emit it. A handler that waits for this subtype will not receive command output. When you send a command such as `/context` or `/usage` as a prompt, the output arrives as an `SDKAssistantMessage`.

```typescript
type SDKLocalCommandOutputMessage = {
  type: "system";
  subtype: "local_command_output";
  content: string;
  uuid: UUID;
  session_id: string;
};
```